**Q: A teammate says retry logic for `schema_enforcement_failed` is redundant because the Claude SDK covers it. True?**

Your teammate is mistaken. When a request stops with `schema_enforcement_failed`, the SDK doesn't retry it. That stop reason, available on models later than Claude 5.5, means a structured outputs response didn't match its schema, and the second attempt is yours to make.

Write it in your own code: check `stop_reason`, discard the response without running its tool calls, and send the request again. The request is valid, so it can succeed. Server tools that already ran can run again on the retry. If the failure repeats, confirm that the prompt and schema ask for the same keys and values.